Long-lived identity provider tokens can fail verification in Workload Identity Federation on Claude Platform even while they are unexpired. Anthropic subtracts `iat` from `exp` and requires that the result not exceed a cap tied to the issuer. Unless it has been changed, that cap is 1 hour. To admit longer tokens from a particular issuer, adjust that issuer's configured maximum lifetime in the Claude Console, where it is set per issuer.